**Where can I plug in the `user_...` IDs from the directory?**

*I assumed `user_ids[]` works on every Compliance API list. Does it?*

Not on all of them. The IDs returned by List organization users in the Claude Compliance API, such as `user_01WxYzAbCdEfGhJkMnPqRsTu`, are reusable elsewhere, but the filter varies by endpoint. The Activity Feed takes them in `actor_ids[]`. Chat and message retrieval and the remote session list take them in `user_ids[]`. The local session list offers no user filter at all. To work out whose local session is whose, read `user.id` on each session object and match it to your directory IDs.